**Cancelling a deletion request or finding an export's files in Zoom**

Calling off a data deletion request and finding the files that an export request makes available for download are two separate tasks in the Zoom Accounts API, yet they share one path keyed by `requestId`.

```http
DELETE https://api.zoom.us/v2/data_requests/requests/{requestId}
GET https://api.zoom.us/v2/data_requests/requests/{requestId}
```

The method decides which task runs. As inventoried by the rest-api skill of the Zoom plugin in the knowledge-work-plugins repository, the cancellation is `CancelDataRequest` and the file listing is `GetDownloadableFilesforDataRequest`.